Claude for iOS and Claude for Android each handle their own subscriptions on the device. When a Pro, Max, or Ultra plan is subscribed to through Claude for iOS, the subscription and payment are handled directly on the iOS device. When the plan is subscribed to through Claude for Android, both are handled directly on the Android device. Cancelling such a plan follows the steps for the mobile platform it was bought on.